Claude for Education setup begins with reading, before the account itself is configured. Anthropic asks a university's Admins, Owners, and Primary Owners to review three Claude Help Center resources first: the important considerations before enabling single sign-on (SSO) and JIT/SCIM provisioning, the instructions for setting up SSO, and the instructions for setting up JIT or SCIM provisioning.